The scope of a Developer API key on Claude Platform is either one workspace or the whole organization, and it determines how a Claude API request gets its workspace. A workspace-scoped key is confined to the resources within its single workspace. An organization-scoped key leaves the choice to each call: every Claude API request made with it sends a workspace ID header that selects the workspace.